**Where chat and Cowork cost goes for some members**

A member's usage may be absent from both the `chat` and `cowork` product rows of Get Per-User Cost (`/v1/organizations/analytics/user_cost_report`, legacy, Claude Enterprise plans). That happens once the member has Cowork's features inside claude.ai chat turned on, a feature called Chat and Cowork unified. Both kinds of usage then land under one label, which works as a product filter only where the feature is available. That label is `chat_cowork_unified`.